**WebSocket Integration and Frontend phases of the email agent UI state plan**

WebSocket Integration and Frontend are phases 3 and 4 of the unchecked checklist in the undated UI state proposal for the Claude Agent SDK email agent demo. Phase 3 lists six items: broadcasting UI state templates on connect, UI state update messages, a component templates broadcast, component instance messages, component lifecycle handlers and component action handlers. Phase 4 lists five: a custom component loader, a UI state subscription system, a component renderer in chat, interactive component actions and a component panel system.